Fine-grained tool streaming, also called eager input streaming, applies to user-defined tools on the Claude API. It lets an application display a long tool input while the model is still writing it. Two cautions come with it. The input can arrive as invalid JSON, so that case has to be handled before the tool is run. And whatever the application shows or does early, on input that is not yet complete, should be kept to actions that can be undone.